Reuse is built into Claude Managed Agents (beta): an agent is created once, carries a version, and serves later sessions by reference. To point a new session at it from Java, read the ID and version from the creation result and send both back. The accessors are `agent.id()` and `agent.version()`, and the class that carries them is `BetaManagedAgentsAgentParams`. Here `environment` is an environment created earlier.

```java
var session = client.beta().sessions().create(SessionCreateParams.builder()
    .agent(BetaManagedAgentsAgentParams.builder()
        .id(agent.id())
        .version(agent.version())
        .build())
    .environmentId(environment.id())
    .build());
```